Section order is fixed in a Claude API cost-optimization report from `/claude-api cost-optimize`, as are the required shortlist columns; the rest is flexible. The six sections run:

1. Scope, quality bar, baseline, platform, and pages fetched with dates
2. Token profile
3. Ranked shortlist
4. Proposed changes
5. Levers skipped and why
6. Next step or approvals needed

The final section holds a measurement budget ask, an eval prerequisite, or "no changes recommended".